**Q: Which endpoints does the Zoom plugin's sample client hit to create a meeting and to list users?**

The example `ZoomAPIClient` class, which makes Zoom API calls for one customer account, appears in the Marketplace Publishing & ISV Guide of the partner-built Zoom plugin for Claude (`anthropics/knowledge-work-plugins`). It creates a meeting with `POST /users/{userId}/meetings` and lists users with `GET /users`, both under `https://api.zoom.us/v2`:

```javascript
async createMeeting(userId, meetingData) {
  return this.request('POST', `/users/${userId}/meetings`, meetingData);
}

async getUsers() {
  return this.request('GET', '/users');
}
```

The guide's usage example builds a client for a customer account and passes `me` as the user ID when creating a meeting with the topic "Team Sync":

```javascript
const client = new ZoomAPIClient('customer_account_id');
const meeting = await client.createMeeting('me', { topic: 'Team Sync' });
```